**Q: Does the data have to be in my slides already for Claude to chart it? And can I tweak the chart afterward?**

Claude for PowerPoint accepts data from either of two places: it can chart data that is already in your deck, such as the figures in a table on a slide, or data that you describe to it in the chat. What it generates is a native PowerPoint chart, so it remains editable once it is on the slide. You can reposition elements, adjust colors, and restyle the labels directly in PowerPoint.